**One release and two initiatives: comparing parts of Anthropic's August 21, 2026 security announcement**

When Anthropic announced on August 21, 2026 that the Claude Mythos 5 model had arrived in its Claude Security product, it attached two further pieces of news in a single sentence: "We're also launching a $35M fund to help secure open-source software, and sharing plans to expand our Cyber Verification Program." The three items differ in kind and in how far along each one was.

| Item | What kind of news it was | Status in Anthropic's wording |
|---|---|---|
| Claude Mythos 5 in Claude Security | Product access for security teams on Claude Enterprise plans | Available now, in public beta |
| The $35M fund | Money to help secure open-source software | Being launched |
| The Cyber Verification Program | An Anthropic program that the company meant to expand | Plans being shared |

The first item was the headline. It had a defined audience, security teams on Claude Enterprise plans, and a defined release stage, public beta.

The fund pointed at a different beneficiary. Its stated goal concerned open-source software, and it was the only item of the three to carry a dollar figure, $35M.

For the Cyber Verification Program, Anthropic's verb was "sharing plans." It did not say on August 21, 2026 that the program had already grown. It said that it was making known its plans to expand the program.